The AWS Transform plugin for Claude covers four platform migrations. It converts .NET Framework applications to .NET 8/10, transforms mainframe COBOL into Java, moves VMware virtual machines (VMs) to EC2, and migrates SQL Server databases to Aurora. Each pairing has a named starting platform and a named target.